**A conversation about picking a first sales task for Claude**

A new account executive asked her manager what to try first, now that her calendar, email and CRM were connected to Claude.

"Something you've already done several times," he said. "You'll know what a good result looks like, so you can judge what comes back. The quarter just ended, so I'd go with the territory review."

She asked whether Claude could build the deck itself or would only help with analysis. He explained that once Claude has access to the sales tools, it can create decks and documents from CRM data, and that a territory review is one of them, along with account plans and customer one-pagers.

"And when you want changes?"

"I can edit a slide myself, or I can leave a comment asking Claude to change it. Our sales engineer can do the same. I can comment on each slide before the meeting, so we finish the deck together."

She mentioned that a customer had asked for something short to pass to an executive. He suggested the one-pager as her second request. Claude makes it as a designed page from the same account facts as the review, with internal numbers left out. He added that she should read and evaluate either result before using or sharing it.